**Q: I keep seeing "Claude Managed Agents for Amazon Bedrock" mentioned. I assumed Anthropic runs it and handles the data, since it's Claude. Is that right?**

No, AWS fills both of those roles. With Claude Managed Agents for Amazon Bedrock, AWS operates the service and AWS processes the data. The offering lets teams build and run agents that can work for hours at a time. Anthropic announced it at AWS re:Invent, and at the time of that announcement it was in public preview. It was one of two new ways to build with Claude on AWS introduced there, the other being Claude via AWS AI Factories.